Once the tests finish, an application on the Messages API owes two things: a reply to the `wait` call (`toolu_02`) that it left unanswered, and the outcome for the still-open `run_tests` call (`toolu_01`). Both fit in the same turn, as two blocks side by side:

```json
{ "role": "user", "content": [
  { "type": "tool_result", "tool_use_id": "toolu_02", "content": "A result arrived." },
  { "type": "tool_result", "tool_use_id": "toolu_01", "content": "227 passed, 1 failed: test_login" }
] }
```

This single `user` message is how async tools (Claude Opus 4.8 and newer models) can deliver an outcome after a wait.